An orchard cooperative has one agent server for harvest planning and another for cold-storage logistics. Both send model calls through a shared gateway, whose developer has been telling them apart by source address and wants a proper tag.

Self-hosted Claude Managed Agents has a setting for this. By default, the server fills the request body field `metadata.user_id` with `cma-server`. Every server uses that same label, so it says nothing about your deployment, your users, or your sessions. Set `inference.metadata.user_id` on each server, and the identifier that you choose is sent in place of the label.

The setting matters only where the field is sent: calls to the Claude API, to Microsoft Foundry, and to a model gateway that accepts the same requests as the Claude API. If a gateway or proxy passes a call on to another provider, `metadata.user_id` can go with it.